**Q: I want to look at some companies that no longer trade on an exchange. I assume the Financial Datasets plugin for Claude only covers stocks that are listed today?**

That assumption is mistaken. According to its listing in the Claude marketplace, Financial Datasets covers both active and delisted U.S. tickers, 27,000+ of them in all. A ticker is the symbol that identifies a stock, and a delisted one has been removed from its exchange. The listing describes what Claude receives as "structured, real-time stock market data", and it names historical prices alongside real-time ones. Note the geographic scope of that figure: the 27,000+ count refers to U.S. tickers.